**Decision guide: does a task call for Preset CLI Skills?**

The Claude marketplace listing for the Preset CLI Skills plugin sets clear limits on when to use it. These questions apply those limits to a task.

*Is the work an explicit shell, scripting, or CI/CD workflow driven by `sup`?* If so, the plugin fits. `sup` is a command-line interface (CLI), and the plugin's skills exist for workflows of those three kinds that run through it. CI/CD refers to automated pipelines for building, testing and releasing software. A user who asks for a shell script built around `sup`, or for a pipeline step that runs `sup`, is asking for this kind of work.

*Is the work MCP-only?* Then the listing says not to use the plugin. A task carried out entirely through MCP (the Model Context Protocol) falls outside its scope.

*Does the user want HTTP or SDK code?* In that case the plugin should not stand in for direct API calls. If a developer asks for code that sends HTTP requests or uses an SDK (software development kit), Preset CLI Skills is not meant to replace that code with a CLI workflow.

The listing puts the rule in one sentence: "Use only for CLI workflows; do not use for MCP-only work or as a substitute for direct API calls when the user wants HTTP/SDK code."

When a task does qualify, note the package name. The CLI is called `sup`, but on PyPI, the Python Package Index, it is distributed as `superset-sup`.